Bryan McCann, CTO of You.com, described the impact of integrating Claude across the platform's features, which include the Research Agent and coding assistance. In Anthropic's customer story on You.com he said, "The reasoning, agentic capabilities, tool use, and overall answer quality for many users has increased so much." The statement is McCann's own assessment and does not refer to a named Claude version.